A developer who shortens a long, cached Claude prompt and sees the bill barely move has met a measured pattern: inert text costs almost nothing once prompt caching covers it. The spend sits in what the prompt makes the app do. One more round of tool calls raised the cost of an eval case by about a third in one breakdown. Triggered actions, rather than prompt length, are therefore the driver of prompt cost, though uncached text does not get the near-free treatment.